The ant CLI, invoked as `ant`, brings the Claude API to the command line. Anthropic provides it as official tooling for two kinds of use: running inside shell scripts and working interactively. Typed flags and response transforms are among its features. Releases are published at `github.com/anthropics/anthropic-cli`, and the latest version is `2.24.0`.